**How do I run the tests?**

Kofi is a new hire who has cloned a sample agent project and found files full of test tasks. He cannot tell which script executes them or what settings it accepts.

In the support-desk example of Anthropic's single-agent-loop-kit repository, the eval runner is `evals/run_eval.py`. It lives in the same directory as the example's two evals (sets of tasks used to score the system), `evals/golden.jsonl` and `evals/routing_accuracy.jsonl`. To see which options the runner takes, Kofi passes it the `--help` flag:

```
evals/run_eval.py --help
```

The runner matters because the kit relies on measurement: every change is scored on the same eval before and after, and a subagent goes away only when the numbers show that its replacement holds. For the procedure as a whole, `RUNBOOK.md` in the example explains how to run the kit on it.